**Confirming that an offboarded member is gone from a Claude organization**

A few minutes is the normal wait for a removed member's sign-ins to end, those on Claude Desktop's SSH remote machines included. With SCIM, where the identity provider manages membership, count that wait from the moment the provider has sent the change. The removal still needs checking, under the person's current email address and, if the identity provider changed it at some point, under the earlier one too. Make that check at claude.ai under **Organization settings > Members**.